**I keep slamming into 429s on the Zoom API. Can I slow down before I actually hit the wall?**

Yes. The rate-limiting strategy guide in the rest-api skill of the partner-built Zoom plugin, in Anthropic's knowledge-work-plugins GitHub repository, calls this Strategy 2, "Proactive Throttling": monitor your remaining quota and ease off before the limit arrives. Its `throttledRequest(url, options)` example reads three headers from each response and starts throttling once fewer than 10% of requests are left:

```javascript
const remaining = parseInt(response.headers.get('X-RateLimit-Remaining') || '999');
const limit = parseInt(response.headers.get('X-RateLimit-Limit') || '999');
const category = response.headers.get('X-RateLimit-Category');

if (remaining < limit * 0.1) {
  // throttle here
}
```

`X-RateLimit-Category` supplies the category name for the warning that gets logged, and the other two headers drive the decision.